**Q: Does `--release-idle-session-min` release a session that's stuck on a subagent's permission prompt?**

Since Claude Code 2.1.349, it does for nested subagents. That release changed the self-hosted runner's option so that it also releases a session that waits at a nested subagent's permission prompt:

```
--release-idle-session-min
```

Anyone who operates the runner with this option should note the warning that comes with the change: save uncommitted changes in a `post-session` hook. That advice applies because a session paused at such a prompt can now be released while it is still waiting.